**I'm building an Unreal Engine project and want Zoom meetings inside it. Does Anthropic's plugin repository have anything for that?**

Yes. The partner-built Zoom plugin in Anthropic's knowledge-work-plugins GitHub repository includes a skill named `zoom-meeting-sdk-unreal`. The plugin is a Claude plugin for planning, building and debugging Zoom integrations, and this skill covers the Zoom Meeting SDK for Unreal Engine. It is meant for Unreal projects that embed Zoom meetings through C++ and Blueprint wrappers, and its scope includes "wrapper-to-SDK mapping concerns," meaning questions of how the Unreal wrapper corresponds to the Meeting SDK. The skill file is at `partner-built/zoom-plugin/skills/meeting-sdk/unreal/SKILL.md`, and it points to Zoom's documentation at https://developers.zoom.us/docs/meeting-sdk/unreal/.